Exceptions attached to a GPL-covered work do not have to travel with every copy, because whoever conveys a copy may strip them from all of it or from any part. New exceptions can be attached too, on material that the person added to the work and for which that person has or can give appropriate copyright permission. Both options concern "additional permissions", the name that section 7 of the GNU General Public License v3.0 gives to such exceptions. The anthropics/skills repository lists FFmpeg 7.0.2 under this license in its third-party notices.